**`claude -p "query"`**

In the Claude Code command-line interface, `claude -p "query"` sends the quoted query via the SDK and then exits, so no interactive session stays open. The command also processes content that is piped into it from another program, following the pattern `cat file | claude -p "query"`.

```bash
claude -p "explain this function"
cat logs.txt | claude -p "explain"
```

In the second example, the contents of `logs.txt` are the piped content and "explain" is the query.